A planner sees a cycle time of 4 in an export with no unit in the header, and a colleague says it is obviously minutes. The claude-for-manufacturing plugin's consolidated dataset does not make that guess. Its `run_time_unit` column takes `min`, `h` or `undeclared`, and the value comes from the header or a unit column, never from how large the number is. Her 4 is recorded as `undeclared`. The figures in `setup_hours` and `run_time_per_unit` stay exactly as the originating system states them and are never converted. The `time_unit_flag` column is set in two cases: a unit is undeclared, or the `routings` and `operation_actuals` tabs use different units for the same part and operation. The flag names both units and computes no conversion.